**The `effort` field of a hook input (Python Agent SDK)**

`effort` is an optional field of `BaseHookInput`, the `TypedDict` whose fields appear in all hook input types of the Python Agent SDK (`claude-agent-sdk`). Its type is `HookEffort`, and it gives the effort level when the hook runs. An example value is `{"level": "high"}`. Because the field is declared `NotRequired`, a given hook input may arrive without it.

```python
# Excerpt from BaseHookInput
effort: NotRequired[HookEffort]
```